**A code review job stops on the team's own infrastructure**

Marek, a platform engineer, set up a scheduled code review agent to run on infrastructure his team hosts itself, with a GitHub repository attached. After the first scheduled run, the job stopped on its own.

The job is a Claude Managed Agents deployment (beta), created with `POST /v1/deployments`. Its `environment_id` selects the environment, the container configuration for sessions, and its `resources` array lists repositories, files or memory stores for those sessions. The deployment object now shows:

```json
{
  "status": "paused",
  "paused_reason": {
    "type": "error",
    "error": { "type": "self_hosted_resources_unsupported_error" }
  }
}
```

`self_hosted_resources_unsupported_error` means that the deployment configures resources but its environment is self-hosted and cannot mount them. Nothing was archived or deleted. The cause is the combination of a self-hosted environment with configured `resources`, which the failed scheduled run recorded before the deployment auto-paused.